Claude Ship, Anthropic's product for reviewing, fixing, and approving pull requests, is available on Claude Team and Enterprise plans for repositories hosted on GitHub, as of its November 23, 2026 launch. Three kinds of organizations cannot use it: those with Zero Data Retention, those with the HIPAA configuration, and those with customer-managed encryption keys.